Sofia, a security engineer reviewing tools for her company's legal department, asks what happens if an outside party's name in a contract begins with an equals sign and ends up in an exported spreadsheet.

The integration-management skill in Anthropic's corporate-legal plugin addresses this risk, called formula injection: text placed in a cell is treated as a formula instead of as text. The skill requires Claude to neutralize it before writing any cell in Excel, Sheets or CSV output.

Its reasoning is that counterparty-sourced text is attacker-controlled. It lists contract quotes, party names, registered agent data and CLM exports as examples. A cell that starts with `=`, `+`, `-`, `@` or certain whitespace characters, such as a tab or a line break, will be interpreted as a formula or will break the row structure. Sofia's case is covered, and the fix is a single-quote prefix on the cell.